A technologist supporting an equity research desk has been asked to set up an overnight routine for earnings season, and she would rather not design every step from a blank page. Anthropic's guide "The AI investment firm" points to a place to begin: it says Anthropic's financial services plugins are a starting point for these steps. The steps in question form the earnings-night workflow. A scheduled agent reads the release, transcript and filings through connectors, compares the results with consensus estimates and with the team's model, updates that model, and drafts a first-take note, meaning an initial write-up of the results. The guide calls the plugins a starting point, and the workflow ends with an analyst editing the note and looking over a marked-up model.